The Sales plugin for Claude is one of Anthropic's pre-built role plugins, and it is customized with three inputs. Connect your CRM, like HubSpot or Salesforce, along with your call-recording tool. Share your qualification framework, deal stages, and competitive positioning. Reference proposals and outreach that landed well. With those in place, the `/call-prep` skill produces briefs using your framework and recent call context, and the `/forecast` skill weights pipeline by your stage probabilities.